**Which port does the Claude Code self-hosted runner use for health checks and metrics?**

*I'm new to this and wiring up monitoring. Where do I probe the runner, and what if something else already has that port?*

By default the self-hosted runner, the process that executes Claude Code cloud sessions on your hosts, listens on port `8080` and serves two paths there: `/healthz` and `/metrics`. To move the listener, pass `--health-port <port>` or set the environment variable `SELF_HOSTED_RUNNER_HEALTH_PORT`; the flag takes precedence if both are set.

```bash
claude self-hosted-runner \
  --environment-secret-file /etc/claude/secret \
  --health-port 9090
```

Setting the port to `0` disables the listener, so neither path is served. Self-hosted environments are in public beta on Team and Enterprise plans.